Graduate students who postpone research while a literature review drags on for months, drug development teams that repeat failed approaches without knowing it, and breakthroughs across disciplines that nobody finds all trace back to one cause: too much scientific literature for anyone to absorb. This account of the bottleneck's costs appears in Anthropic's case study on FutureHouse, the nonprofit that builds Claude-powered research agents.